Drafting the local employment agreement for a hire in a new country falls to outside counsel, and choosing between an employer of record (EOR) and an entity falls to the appropriate decision-makers. The planning tool's part is narrower: it frames the EOR vs. entity question and flags that counsel has to write the agreement. The international-expansion skill in the employment-legal plugin of Anthropic's claude-for-legal repository describes its own role in these terms.